`anyOf` with a null branch is a way to mark a schema value as possibly missing when you use structured outputs or strict tool use on Claude Sonnet 5.6. For a string value, it looks like this:

```json
{ "anyOf": [{ "type": "string" }, { "type": "null" }] }
```

The branch matters when the schema requires a value that the text being processed doesn't contain. Without it, the model can invent the value or fail to match the schema. A prompt that asks for `null` doesn't solve this alone.